Consider a repository holding application modules, a test suite, a README with a usage example, a notebook and a folder of copied third-party code. Moving it from 0.x to 1.x of the `anthropic` Python SDK means updating matches in the first four, provided they fall within the agreed scope. A changed test must still check something real afterward. The copied folder is vendored third-party code, and like installed packages it is never touched by the upgrade.